**Design note: prompt caching layout for a long computer use session**

*Context.* The agent calls the Claude API repeatedly with the computer use tool, and every turn appends `tool_result` blocks, some holding screenshots. The model does not have preserved thinking, so older screenshots are pruned (removed from the history). The aim is to keep prompt caching effective while the history changes.

*Breakpoints.* A request may contain four `cache_control` breakpoints. The first goes after the system prompt and tool definitions. As many as three others go on the latest turns, each on the final `tool_result` block of its turn, and they move forward every turn. At turn 12, for example, they sit on turns 10, 11 and 12; at turn 13 they sit on 11, 12 and 13.

*Batch actions.* Claude often issues several computer actions in a single turn, called a batch action, which yields several results. Marking more than one of them wastes breakpoints: they behave as a single breakpoint, yet each one uses up a slot out of the four. The design marks only the last result.

*Pruning schedule.* Removing a screenshot invalidates the cache, so a one-per-turn policy would invalidate it on every turn. The design removes many at once, following the reasonable default of pruning every 25 turns and keeping the last three.

*Image dimensions.* Between prunes the request can hold more than 20 images, at which point a tighter width and height limit applies to each. Screenshots at or under 1920x1080 meet it. Screenshots that exceed it get resized before they are first sent; if they stay oversized, the pruning interval must be short enough that the count never passes 20.